`url_not_accessible` and `unavailable` sound alike but mean different things in results from the Claude API's web fetch tool. The first reports that the content could not be fetched because of an HTTP error, and the second reports an internal error. A second pair is also easy to confuse: `too_many_requests` means a rate limit was exceeded, whereas `max_uses_exceeded` means the maximum number of web fetch tool uses was exceeded.